**Submissions, hot leads and analytics in Claude**

Looking over submissions, finding out which leads are hottest and following analytics can all be done from a Claude conversation, according to one plugin's entry in the Claude marketplace. That entry adds that hosting, domains and custom branding are part of what users get. The plugin making these claims is Productised.